Cache reads have collapsed for a public library's reading-recommendation chat on the Claude API, and the developer has been commenting out prompt features one at a time to find the cause. A diff of real traffic locates it directly.

Log the full JSON body of several consecutive requests. Strip every `cache_control` marker, since the moving breakpoint always differs without breaking the prompt cache. Then diff each adjacent pair.

```python
def strip_markers(node):
    if isinstance(node, dict):
        return {k: strip_markers(v) for k, v in node.items()
                if k != "cache_control"}
    if isinstance(node, list):
        return [strip_markers(v) for v in node]
    return node
```

Differences at the end are the new turn and can be ignored. The first divergence that remains inside the overlapping region, where the earlier prompt should repeat as a prefix of the later one, is the point at which the cache was invalidated.